# Questions and answers on advisor eligibility in the Claude advisor tool

These answers cover the advisor tool in the Claude Messages API, a beta feature enabled with the header `advisor-tool-2026-03-01`. The executor is the model doing the task, and the advisor is the model it consults for guidance.

**Is any advisor valid no matter which listed executor I use?**
Two are. Claude Mythos 5.2 (`claude-mythos-5-2`) and Claude Fable 5.2 (`claude-fable-5-2`) appear for every executor in the compatibility list, and no other model does.

**Can an Opus model advise Claude Fable 5.1?**
No. Fable 5.1 and Mythos 5.1 executors exclude all Opus, Sonnet and Haiku models. Their four choices are `claude-fable-5-1`, `claude-mythos-5-1`, `claude-fable-5-2` and `claude-mythos-5-2`.

**Can a Haiku model advise Claude Opus 4.6?**
Claude Haiku 5.5 can. A `claude-opus-4-6` executor accepts 16 advisors: Mythos and Fable 5.2, 5.1 and 5, Opus 5.6, 5.5, 5, 4.8, 4.7 and 4.6, Sonnet 5.6, 5.5 and 5, and Haiku 5.5. Sonnet 4.6 isn't one of them.

**Does it work the other way, with Opus 4.6 advising Haiku 5.5?**
It doesn't. Haiku 5.5 (`claude-haiku-5-5`), the model for high-volume, latency-sensitive classification, extraction and routing, shares a 15-model set with Claude Sonnet 5 (`claude-sonnet-5`). That set is Opus 4.6's 16 advisors minus Opus 4.6 itself, so Sonnet 4.6 is excluded there as well.

**Which executors take Haiku 5.5 as advisor?**
Besides Opus 4.6, they are Sonnet 5, Sonnet 4.6, Haiku 4.5 and Haiku 5.5.

**Can Claude Haiku 4.5 advise itself?**
No. Haiku 4.5 fills only the executor role and is never an accepted advisor.